Renewal talks are coming up at an accounting practice on Claude Enterprise, and a partner hands the in-house developer two questions. How many people use Claude in a typical week compared with the number of seats? And has anyone taken up the skills and connectors that were set up in the spring? The developer had been planning an email survey.

The Claude Enterprise Analytics API answers both. Its activity summaries give organization-level daily, weekly, and monthly active users, together with seat counts and pending invites, which settles the first question. Its project, skill, and connector usage data gives adoption breakdowns for classic projects, the new projects experience, skills, and connectors, which settles the second.

This engagement and adoption data is available on all Enterprise plans. Calls need an Analytics API key with the `read:analytics` scope, created in claude.ai by the primary owner.